**Q: Quick check: the PDF-to-image script in the anthropics/skills pdf skill gives one PNG per page, correct?**

Correct. The script converts the PDF to PNG images, one for each page, and takes the PDF file and an output directory as its arguments:

```
python scripts/convert_pdf_to_images.py <file.pdf> <output_directory>
```

The skill's FORMS.md says to run it from the directory where FORMS.md itself lives. In the workflow for PDFs with fillable fields, Claude runs it after extracting the field information and then analyzes the images to determine what each form field is for.